A Claude Code plugin subagent that appears under its file name, even though its frontmatter sets a different one, may have exceeded a length limit. Once the value runs past 256 characters, Claude Code disregards it and treats the agent as if no name had been given, so the file supplies the name. The field subject to this limit is the frontmatter `name`. Shortening it to 256 characters or fewer keeps it within the limit.